An endpoint engineer already pushes Claude Code's managed settings, with hooks and permission rules, to agency laptops. Now Claude Desktop on Claude for Government is arriving on those devices, and she needs to know whose rules govern Code sessions.

It depends on whether the organization's Claude Code settings reach those sessions. If they do, Claude Code follows them in place of the policy in her managed settings, hooks and permission rules included, except for the keys Claude Code reads from every admin source. The restrictions Claude Desktop applies as managed policy hold too, unless the organization's settings override them.

If the organization's settings don't reach Code sessions, the `parentSettingsBehavior` value in her managed settings decides whether Claude Desktop's managed-policy restrictions, including the shell sandbox, still apply alongside them. She should check that value before rollout.